Claude reaches a language school's timetable service through a main deployment and a second one that few people remember. After the new signer was registered, the developer issued a new server certificate for the main deployment and ticked the task off.

The task is only partly done. When a Claude Enterprise MCP tunnel uses a server certificate that you supplied, deploying from the new certificate authority (CA) means renewing the server certificate from that CA on every install. The check uses the new CA's certificate, the `ca.crt` saved in its new directory.

A forgotten install becomes a problem at the last step. When an Owner revokes the old CA, requests fail immediately on any install that still uses it, until an Owner adds it again or you replace it. List all installs, renew on each one, and check against the new `ca.crt`.